**Claude Opus 5.5 as the cross-document analyst**

Claude Opus 5.5 produced the cross-document analysis in the sample run of the Claude Cookbook recipe "Using Haiku as a sub-agent" (published March 13, 2024). Working from extracts that Claude Haiku 5.5 sub-agents had pulled from four quarterly PDFs, it built a table of Apple's fiscal 2023 net sales with quarter-over-quarter (QoQ) and year-over-year (YoY) changes. The table showed QoQ moves of −19.1% in Q2, −13.7% in Q3 and +9.4% in Q4. Opus also noted that the four quarters add up exactly to the reported full-year total of $383,285M.